While Claude is still streaming its second tool call, the first one may already be complete, and an independent read-only search could be running. A Claude API agent loop can launch it as soon as that call's own end marker arrives, provided the parsed input passes validation against the tool's schema. The stop reason is not known yet, which is why tools that change anything are excluded and why the result is kept only when the response finishes with `tool_use`. The marker to watch for is the `content_block_stop` event.